**Decision guide: "Always allow," "Ask each time," or no voice sharing in Claude**

Claude for iOS and Android lets people on Free, Pro, Max, and Ultra plans share recordings of voice mode conversations and dictated prompts with Anthropic, to help improve voice mode and dictation. Team and Enterprise plans and organizations with zero data retention (ZDR) don't have the option. Eligible users have three positions to choose from.

**Leave sharing off** if you don't want to contribute audio. This takes no action, because sharing stays off unless you turn it on.

**Choose "Ask each time"** if you want to decide conversation by conversation. Once you've opted in, a card sometimes appears after a conversation and asks whether to share its audio recording and voice chat data. Tapping "Allow" shares the recording, and tapping "No thanks" deletes it. While you decide, the recording is held temporarily, usually for less than a day. If you don't share it, it's deleted. A conversation for which no card appears also has its recording deleted.

**Choose "Always allow"** if you want eligible conversations shared automatically. This is the one mode in which the absence of a card doesn't mean the recording was deleted.

Claude offers the choice between the two modes the first time you tap "Allow." In either mode, Anthropic keeps only audio that you have chosen to share, and it keeps those recordings for 30 days before removing access and deleting them from its systems. You don't have to wait that long: you can tap "Delete shared recordings" or delete your Claude account at any time.